**Q: I'm dumping Zoom Meeting SDK frames to a .yuv file on Linux. All three color planes are the same size, so I write width times height bytes for each, right?**

No, only the Y plane is that large. In the recording-bot pattern from the Zoom plugin's Meeting SDK Linux guide, a YUV420 (I420) frame is written as three contiguous planes in the order Y, U, V. The Y plane takes `width * height` bytes, while U and V each take `(width/2) * (height/2)` bytes. The dimensions come from the frame itself:

```cpp
int width = data->GetStreamWidth();
int height = data->GetStreamHeight();

videoFile.write(data->GetYBuffer(), width * height);
videoFile.write(data->GetUBuffer(), (width/2) * (height/2));
videoFile.write(data->GetVBuffer(), (width/2) * (height/2));
```

Here `data` is the `YUVRawDataI420*` passed to `onRawDataFrameReceived`.